A team that wants local code reviews in Claude Code to respect its own review instructions can keep them in one file at the root of the repository, on the default branch. That file is named REVIEW.md. Anthropic announced this behavior in its claude.com changelog on Nov 30, 2026, under the headline "Local code reviews in Claude Code now follow REVIEW.md".